"How often do our people ask Claude to rebuild an artifact in another tool?" asks a product manager who is deciding which third-party applications deserve training sessions.

The Compliance API feed at `GET /v1/compliance/activities` has an activity for this: `claude_artifact_partner_send_requested` (`ClaudeArtifactPartnerSendRequested`). It records that a member used "Send to" on an artifact to ask Claude to make a copy in a partner application, meaning a third-party application listed in Claude's connector directory.

```http
GET /v1/compliance/activities?activity_types[]=claude_artifact_partner_send_requested
```

She should read the resulting count with two limits in mind. The activity is recorded whether or not Claude made the copy, so it measures requests and not finished copies. These requests are also reported by the member's Claude app, and some may not be recorded, so the total can fall short of the real number.